Artifact watching in Claude Code changed in version 2.1.283 (September 25, 2026). A watch that was armed automatically was given a time limit: it ends after 3.5 hours with no activity. The limit concerns automatic watches, not a watch that you asked for. Publishing the artifact again, or watching it again, re-arms the watch.